Compliance API coverage for Claude Cowork and Claude Code is included with the Compliance API itself and works with an organization's existing Compliance Access Key. There is no separate integration to build. An organization that already has the Compliance API enabled can query the new session endpoints directly, and one that does not can review the Compliance API documentation to enable it.